`code_execution_20250522` is an earlier version of the code execution tool that projects built on Claude Opus 4.1 may still declare. When such a project moves to Claude Opus 5.6, Anthropic suggests considering an upgrade to `code_execution_20260521`. This is a recommendation. The text editor tool is treated more strictly in the same migration, because Claude Opus 5.6 accepts only `text_editor_20250728`.